**Q: We've cleared the auth errors on our Linked billing integration, but unlinking a customer now fails with 403. What's being rejected?**

The API is refusing the caller's identity or the kind of token it used. In Claude Platform OAuth Linked billing (beta), the unlink endpoint, `POST /v1/user_profiles/{id}/unlink`, and the status check, `GET /v1/user_profiles/{id}`, return `403` for the same two reasons:

- The caller is something other than the operator service account of the app whose client ID you passed in `oauth_app_id`.
- The caller is that account, but its token is limited to one session.

If you run more than one app, make sure the client ID and the service account belong to the same one. If they match, switch to a token of that account that isn't restricted to a single session.